Letting someone change one group's shared monthly budget in Claude Enterprise also lets them change the shared budget of every other group, because the permission involved covers the entire org. The people able to set these pooled group budgets are Owners, Primary Owners, holders of the Billing role, and members of custom roles that carry Billing (Can manage).